An in-house paralegal at a furniture maker expects a name check to return a long list of similar marks. She has one afternoon to review it and needs to know which entries deserve attention first, and why each one appears at all.

Haloo Trademark Clearance, a Claude marketplace listing that connects Claude to Haloo, addresses both points. According to Haloo's listing, search results are ranked by likelihood of confusion, that is, by how likely an existing mark is to be confused with the proposed one. The listing adds that each result comes with a legal rationale. The ordering tells the paralegal where to begin reading, and the rationale attached to every entry gives her the reasoning behind it. She gets this ranked list by asking Claude to run a clearance search for the proposed name.